Reviewing a colleague's configuration for Claude Desktop on 3P, school-district technician Mei sees a switch about refresh tokens turned Off on one MCP server. The colleague assumed this would stop the app from requesting `offline_access`, the scope that asks for a refresh token, yet the request still carries it.

The switch is `oauth.appendOfflineAccess` in the `managedMcpServers` entry, and Off does less than he thought. Browser sign-in adds `offline_access` whenever the identity provider lists it in `scopes_supported`, and Off does not stop that. Its only effect is to stop the app asking Google for a refresh token.

The usual choice is to leave the key unset, and it should be left unset for Google. On is for providers that accept `offline_access` where the app cannot see it listed. Mei removes the key from the entry.